Six agents review the same codebase at once through the Claude API, each with its own slight variation of the prompt. The result is six prompt cache writes and no reads of one another's entries. If input cost dominates this job, it pays to cut the number of lanes and make their shared prefix byte-identical, or to let a single worker run six passes in sequence. Either multi-agent design change turns cache writes into cache reads.